A school technology lead was asked by the principal how a classroom app keeps strangers from joining a school's online space, and whether the check would frustrate real teachers and parents. In ClassDojo, Claude powers the safety and identity verification step. Anthropic's ClassDojo case study describes these as conversational verification flows, meaning the check takes the form of a dialogue. Their purpose is to ensure that only authorized users can access school spaces. The case study says this approach improves security while creating a more natural user experience, which addressed both halves of the principal's question. The technology lead listed it among ClassDojo's Claude-powered features, next to the Sidekick teaching assistant and Dojo Tutor.